**Missing permission rules and unmatched plugin servers**

Suppose an administrator of Claude Desktop on 3P (third-party) notices that a permission policy in the Admin Console no longer has rules for an MCP server, or that tool approval settings have stopped covering a plugin's server. Both can follow a rename. Permission-policy rules stay behind and need re-entering in the Admin Console, and a plugin server that matched by name may lose the entry's `toolPolicy`. The setting to check is the `name` of the entry in `managedMcpServers`.